**Claude just answered "Couldn't check this channel just now. Please try again in a moment." Do I need to get an admin involved?**

Probably not, because this isn't a configuration error. Claude Tag checks a Slack channel for guest accounts before replying, and this message means it couldn't finish that check: either the guest-policy lookup or the Slack membership check briefly failed. Claude declined that one reply rather than risk posting where a guest might see it.

Mention Claude again, and the retry usually clears it. An admin is worth contacting if the same channel gets the message repeatedly, since the membership check may be failing on an unusually large channel.